**Q: I read through a Claude Messages API transcript and saw nothing private in it. The thinking blocks are just unreadable blobs, so they hold nothing sensitive, right?**

That conclusion doesn't follow. Thinking blocks record the reasoning Claude produces before its final answer, and they can contain private information. Since the API returns them encrypted, inspecting the transcript won't show you whatever private details they hold.

There is a safeguard on some models. On Claude Mythos 5.2, Claude Fable 5.2, Claude Sonnet 5.5, and Claude Haiku 5.5, only the account that created a thinking block, or an account linked to it, can read it. That check helps keep a shared or leaked transcript from exposing the reasoning it carries.